To see the status of existing agreements with a particular vendor, a user of Anthropic's Legal Productivity Plugin types a slash command followed by that vendor's name. Should the name be left out, the skill's instructions have Claude ask which vendor is meant. The skill is called vendor-check, and its invocation takes this form:

```
/vendor-check [vendor name]
```